**Keeping occasional knowledge out of every Claude Code conversation**

A long, detailed procedure placed in CLAUDE.md shows up in each Claude Code conversation, because that file always loads, and it clutters the ones that have nothing to do with it. Expertise tied to one task has the same problem, as does knowledge that matters only some of the time. Such content is better written as a skill, which enters the conversation only when a request matches it.